# What Claude Code checks when you exit a worktree session

A git worktree is a separate working directory with its own files and branch that shares repository history with the main checkout. Claude Code uses worktrees to keep parallel sessions from editing the same files. When you exit an interactive session in a worktree that Claude created with git, Claude inspects the directory to decide what happens to it. Worktrees made by your own `WorktreeCreate` hook are handled separately, through `WorktreeRemove`.

The inspection looks for three kinds of work: changed or untracked files, uncommitted work inside checked-out submodules, and new commits. Gitignored files fall outside that definition. A `.env` file that you edited in the worktree doesn't count as work and can be lost at exit, so copy out anything you need first.

A worktree with none of the three kinds of work is clean, and Claude normally removes it and its branch automatically. Two situations turn the automatic removal into a question: you named the session, or you resumed it in an existing worktree on Claude Code v2.1.359 or later. In both, Claude asks before removing the worktree.

A worktree that holds work always brings a prompt to keep or remove it. Keeping preserves the directory and branch for a later return. Removing deletes the directory and its branch, together with all the work in them.

Sometimes the inspection can't finish, because Claude Code can't count the worktree's changes or can't inspect its submodule checkouts. Claude Code doesn't treat such a worktree as clean. It prompts you instead of removing it, and the prompt names what it couldn't check.